Does he need to request a token? Tomás, who maintains a fleet-fueling app, has that question after a server certificate renewal on his Claude Enterprise MCP tunnel logged `setup did not finish the change to a new CA`.

That message, like `run init first`, means setup has to run before renewal can continue. The token question turns on who created the certificate authority (CA). If the tunnel's setup component created the CA, Tomás runs setup with a new token. If his own team created the CA, he simply runs setup again, and no token is needed.

After setup finishes, he repeats the renewal. A skipped renewal at that point is expected when setup has already issued a new certificate.